After each deployment, a release manager wants a script to leave a note in the discussion at the bottom of the Confluence runbook page, correct that note later if needed, and read what colleagues answer.

Those notes are footer comments, the page-level thread in Confluence. The confluence-api skill in Anthropic's claude-tag-plugins repository lists the calls. `POST /api/v2/footer-comments` creates one, with a `body` and exactly one parent field: `pageId`, `blogPostId`, `parentCommentId`, `attachmentId` or `customContentId`. A note on the runbook uses `pageId` alone; a reply to an existing comment uses `parentCommentId` alone.

To edit the note, the manager reads the comment's current version and sends that number plus one:

```
PUT /api/v2/footer-comments/{id}
{"version":{"number":<version you read + 1>},"body":{...}}
```

Colleagues' replies in the thread come from `GET /api/v2/footer-comments/{id}/children`.